**Two annoyances in Claude Code: fullscreen scrollback loses older history after a few compactions, and the managed settings prompt returns whenever I log in again. Fixed yet?**

Both were handled in Claude Code 2.1.224. Fullscreen mode now keeps the full pre-compaction history in scrollback across repeated compactions. Before that release, it held only the most recent interval. As for managed settings, the approval prompt stopped re-appearing after a re-login or an org switch, on the condition that the organization's settings are unchanged. Updating to 2.1.224 or later gets you both changes.